**Q: We handle PHI and have locked Claude Tag down to approved Slack channels. Can staff still message it privately?**

Turn that off. On either plan, Team or Enterprise, an organization handling protected health information (PHI) should disable `Allow direct messages`, so every interaction happens in channels, where the channel controls and deletion controls apply. The toggle covers group DMs as well as one-to-one DMs.

One reason is identity: a one-to-one DM from a member who has connected a Claude account runs on that member's account, with their personal connectors.

Disabling DMs has a limit, though. It doesn't keep members' own claude.ai connectors out of channels, where they can still serve a member's own requests once that member allows it.